**Design note: identities that touch files in a self-hosted Claude Managed Agents deployment**

Consider an internal tool that shows the files of one session. It calls the Files API, a preview feature on self-hosted Claude Managed Agents, through the Python SDK, with the client already pointed at the self-hosted server:

```python
import os
from anthropic import Anthropic

client = Anthropic()
session_id = os.environ["SESSION_ID"]
betas = ["managed-agents-2026-04-01", "self-hosted-files-2026-12-09"]

for file in client.beta.files.list(scope_id=session_id, betas=betas):
    print(file.id, file.filename, file.downloadable)
```

**The caller's identity sets the reach.** File access follows the role. The server API key has access to all files, and so do administrators, so a tool that holds that key can get at any file on the server. Someone whose role is `user` or `developer` has a narrower view, made up of what they uploaded themselves plus the files of sessions that they're able to read.

**A custom authorization service has to know about files.** Where the deployment uses its own authorization service, the design includes rules for the actions prefixed `file:`, such as `file:attach` and `file:get`.

**Code in a session is also an actor.** The contents of files live in a file store, which is a bucket or, for servers on one host, a directory. When the server runs on Docker Compose with a bucket, letting it use the host's cloud role opens a second route to the data: session code could assume that role, which would put every file within its reach. The design therefore gives the bucket a dedicated credential and passes that credential to the server.